**Briefing: Where the Learning Style Plugin Came From**

**Subject.** The Learning Style Plugin is kept under `plugins/learning-output-style` in `claude-plugins-official`, Anthropic's GitHub repository for its own plugins. It is packaged as a SessionStart hook, which adds instructions for Claude when a session begins.

**Two predecessors.** The plugin's README describes it as a combination of two output styles. The "Learning" output style is unshipped. The "Explanatory" output style is deprecated.

**Difference from the original.** The plugin is not a straight copy of the unshipped Learning style. It also incorporates all functionality from the explanatory-output-style plugin, so it provides interactive learning and educational insights together.

**For people migrating.** Anyone who previously used the explanatory-output-style plugin finds all of that functionality in the learning plugin, with interactive learning features added.

**What the explanatory side covers.** The educational insights focus on four things: specific implementation choices for the user's codebase, patterns and conventions in the user's code, trade-offs and design decisions, and codebase-specific details rather than general programming concepts.

**Why a hook.** The README compares the SessionStart hook pattern to CLAUDE.md and calls the two roughly equivalent. It gives the hook pattern two advantages, saying that it is more flexible and that it can be distributed through plugins.